**The `actor` field of a `BetaAcademyEnrollment`**

`actor` identifies the member whose Claude Academy enrollment a `BetaAcademyEnrollment` describes. These objects come from List Academy Enrollments, a beta Claude API endpoint for Claude Enterprise organizations (not Claude Platform, or Claude Console, organizations, and not those with HIPAA readiness enabled). The actor is a `BetaAcademyEnrollmentUserActor` object. Other actor types can be added, so check `type` before reading any other field in it.

```json
"actor": {
  "email_address": "user@example.com",
  "type": "user_actor",
  "user_id": "user_01WxYzAbCdEfGhJkMnPqRsTu"
}
```